A short name like `docx` and a generated ID like `skill_01AbCdEfGhIjKlMnOpQrStUv` can both identify a skill (file-based expertise for an agent) in Claude Managed Agents (beta), and both go in `skill_id`. Short names belong to Anthropic's pre-built skills, while `skill_*` IDs come back from creating a skill of your own in the workspace. The field that must match the identifier is `type`: set it to `anthropic` for the short name and to `custom` for the `skill_*` ID.